Claude Tag can draw on several kinds of input when it works on a task in a workspace channel. It can read the channel, search the workspace, and use that channel's connections or attached files. A request should point to the particular inputs that Claude is meant to use. A requester who has an example of a good result should link it, paste it, or tell Claude where to find it.